# Design note: limiting what a gateway token can reach in Claude for M365

## Context

An organization connects the Claude Office add-ins to Claude through its own LLM gateway, using `gateway_api_format: anthropic`, the default format. Users hold a gateway token. The gateway holds a provider credential, which it uses for upstream calls.

This format requires two endpoints: `POST /v1/messages`, which sends messages to Claude with streaming or non-streaming responses, and `GET /v1/models`, which lists available models.

## Risk

The add-in calls only the endpoints listed for its format, but the token is limited by the gateway's routing and not by the add-in's behavior. If the gateway forwards additional paths, such as the Anthropic API's file and batch endpoints, a user's token can call them with the gateway's provider credential.

## Decisions

1. **Dedicated credential.** The gateway's provider credential comes from a workspace, account or project that is used for this gateway and nothing else.
2. **Allowlist.** Users' tokens can reach only the two required endpoints.
3. **Full-path matching.** A route that matches only the start of a path forwards everything beneath it, so a prefix rule on `/v1/messages` would admit `/v1/messages/batches`. Each rule matches the whole path, including whatever part of `gateway_url` precedes the endpoint.
4. **Tokenless preflight.** The browser sends an `OPTIONS` preflight without the token, and the gateway continues to answer it on both allowed paths.

## Other formats

These decisions carry over to the `bedrock` and `vertex` formats. For a gateway whose `gateway_url` ends in `/bedrock`, the rule covers `/bedrock/model/{model-id}/invoke` in full, and only the parts in braces vary.